**Q: Cost options in `/claude-api latency-optimize`?**

There are three, each expressed as a limit on total cost per task in your Claude application:

- **No extra cost** is the default. Total cost per task stays at or below today's. Paid options count only if savings elsewhere cover them.
- **Up to double today's cost** keeps total cost per task within twice today's.
- **No cost limit** makes latency the priority, whatever it costs per task.

If little can be gained inside the limit you chose, or your target can't be met within it, the workflow says so plainly and shows what relaxing the limit would buy. It never relaxes the limit on its own, because that decision belongs to you.